**Q: Top-level fields of an eval case in commerce-builder?**

The commerce-evals skill in the commerce-builder plugin (anthropics/commerce-agents) defines a case as JSON with these fields:

```json
{
  "id": "<flow>-<nnn>-<behavior>",
  "priority": "critical | high | medium | low",
  "difficulty": "easy | medium | hard",
  "tags": ["..."],
  "skip": "<reason, when a case cannot run yet>",
  "state": {"seen_products": ["..."], "cart": [...], "memory": [...], "staged_changes": [...]},
  "turns": ["<the customer's or operator's message>", "..."],
  "expected": {...},
  "notes": "<what the case pins and the fixture fact that decides it>"
}
```

`state` is the precondition, `turns` holds the messages, and `expected` holds the assertions. The skill is the one home of the case shape and the scorer names, and the `/author-commerce-evals` command refers to it for both.